**Is browser use an Opus-only feature? I'd like to try it on Haiku or Sonnet.**

It isn't limited to Opus. The browser use tool on Claude Platform, declared as `browser_toolset_20260801`, supports 14 models across five families:

- Haiku: claude-haiku-5-5
- Sonnet: claude-sonnet-5-6, claude-sonnet-5-5, claude-sonnet-5
- Opus: claude-opus-5-6, claude-opus-5-5, claude-opus-5, claude-opus-4-8
- Fable: claude-fable-5-2, claude-fable-5-1, claude-fable-5
- Mythos: claude-mythos-5-2, claude-mythos-5-1, claude-mythos-5

Check the exact version, since support is listed per model. For Haiku the supported model is claude-haiku-5-5, and for Sonnet you have three versions to choose from. Pass the ID as `model` in your Messages API request and add the toolset entry to `tools`.